Checkout in the shopping agent of Claude for commerce, the open-source blueprint for commerce agents on Claude, stages a summary, and the customer confirms that summary in your app. For stores that use a hosted checkout, your back end returns the checkout URL and the host renders it. The URL is not passed through the model.